**Q: I'm tired of dragging the Zoom SDK's DLLs next to my exe by hand after each build. Can Visual Studio do that for me?**

It can, with a post-build event, a command line that Visual Studio runs after the build. The Meeting SDK Windows reference in the partner-built Zoom plugin for Claude (in Anthropic's knowledge-work-plugins repository) puts these two lines under Build Events, at Post-Build Event → Command Line:

```cmd
xcopy /Y /D "$(SolutionDir)SDK\$(PlatformTarget)\bin\*.*" "$(OutDir)"
xcopy /Y /D "$(ProjectDir)config.json" "$(OutDir)"
```

The first line copies everything in the SDK's `bin` folder, which includes all the SDK DLLs, to your output directory. The second copies config.json from the project directory to the same place.